Common Room's roi-attribution skill requires a confirmation before Claude creates a segment of attributed accounts. Claude asks the user first and shows two details: the proposed segment name and the count. It also checks whether a segment with that name already exists, using `commonroom_list_objects`. These instructions sit in Step 6 of the skill, which is part of the partner-built Common Room plugin in Anthropic's knowledge-work-plugins repository.